**Portability note: one Claude agent, several hosting platforms, evolving tools**

A product that runs the same Claude agent on more than one platform needs a tool-update policy that holds everywhere. The deciding factor is which beta header each platform offers for mid-conversation tool changes, the feature that adds or removes tools between turns through `tool_addition` and `tool_removal` blocks while the cached prefix survives.

| Platform | Can a tool be redefined under its name? |
|---|---|
| Claude API | Yes, with `inline-tools-2026-09-15` |
| Claude Platform on AWS | Yes, with `inline-tools-2026-09-15` |
| Claude Models on Google Cloud (Anthropic managed) | Yes, with `inline-tools-2026-09-15` |
| Microsoft Foundry | Yes, with `inline-tools-2026-09-15` |
| Bedrock Mantle, Vertex | No; only `mid-conversation-tool-changes-2026-07-01`, which works by reference |

Redefinition means a `tool_addition` whose `tool` has type `tool_definition`. Where `inline-tools-2026-09-15` is absent, no block performs that job. The policy there is to freeze each tool's text for the life of a conversation and release new wording only in conversations that start later.

Rewriting the entry in `tools[]` is a poor fallback on any platform. The prompt cache starts over, and thinking blocks from earlier turns stop being valid. Returning them yields a 400 for all accounts on Claude Opus 5.6, Claude Sonnet 5.6, Claude Fable 5.2 and Claude Mythos 5.2, and possibly on further models that run the check.

Shared code should build the blocks through `client.beta.messages`, where the SDKs type them, and pick one of the two headers above per platform. Any header or block shape left over from earlier previews is deprecated and should be removed.